Server-managed settings, which Claude Code sessions fetch from the admin console, have an authentication requirement: the session must fetch them with an eligible login to the organization or with an OAuth token issued for it. Fleets that authenticate with API keys need a different route. That holds for keys configured directly and for keys generated by an `apiKeyHelper` script. For those fleets, an administrator delivers the `availableModels` allowlist, which restricts the models users can select, through MDM or managed settings files.